A legal operations manager once saw a form letter go out with the previous recipient's name and a due date left over from another file. He wants to know which parts of a reusable letter always have to change. Anthropic's Legal Productivity Plugin lists them in its `/legal-response` skill, which states: "Every templated response MUST be customized with" five things.

The first is correct names, dates and reference numbers. The second is the specific facts of the situation, and the third is the applicable jurisdiction and regulation. Fourth come correct response deadlines, based on when the inquiry was received. The last is an appropriate signature block and contact information. This required customization applies to every inquiry type and belongs to Step 5, where Claude fills in the template. The generated response is not legal advice and should be reviewed by qualified legal professionals before sending.